Last spring, the payroll team at a construction conglomerate submitted an application for Anthropic's safeguards program. Now a developer on the site-inspection team, building a punch-list assistant on Claude Platform, is drafting a second one because nobody told him about the first.

He should stop drafting. Enterprise Frontier Safeguards (EFS), in beta, takes one application for the whole company, and a company that already applied does not apply again. The single application is made in Anthropic's Verification Portal from the organization where the company plans to use EFS or the data retention exemption, which lets an organization that already has Legacy zero data retention use supported Covered Models under it. On Claude Platform, other Claude organizations can be linked after approval. Government bodies follow a different rule: each government agency applies separately.